**When an MCP tool fails inside a Claude Code plugin command, it's best to print the full internal error so that the user sees everything, right?**

No, Anthropic's plugin-dev toolkit advises the opposite. The tool-usage guide in its mcp-integration skill says a plugin command should not expose internal error details to the user when an MCP (Model Context Protocol) tool call fails. The command first checks which type of error occurred, such as auth, rate limit or validation. It then gives a helpful error message and suggests remediation steps. The guide writes the instructions this way:

```markdown
Steps:
1. Call MCP tool
2. On error:
   - Check error type (auth, rate limit, validation, etc.)
   - Provide helpful error message
   - Suggest remediation steps
   - Don't expose internal error details to user
```